A log search can return far more lines than a question about error counts requires. If a script receives those lines first, it can filter out the irrelevant ones, aggregate the rest into totals, or save them to a file. The context window then gains nothing but the script's final output. Claude handles big tool results this way under programmatic tool calling, which runs through the Claude API's code execution tool on select models, Claude Opus 5 among them.